App Attest setup for the Claude API has prerequisites on both the Apple and Anthropic sides. The developer needs their Apple Developer Team ID and the admin role in their Claude Console organization. In Xcode, they add the **App Attest** capability to the app target under **Signing & Capabilities**. These steps prepare an iOS or macOS app to authenticate from the device through the Claude for Foundation Models Swift package, which is in beta.